**A tool call ran even though the hook printed an error**

In Claude Code, a hook can write an error to stderr and still let the tool call through, as happens when it exits with code 1 and prints no valid JSON. The sign of this is the hook's stderr displayed beneath a notice in the terminal transcript. That notice has the form `PreToolUse:<tool> hook failed`, such as `PreToolUse:Bash hook failed` for the Bash tool. The displayed stderr can be truncated, and the way to see the full text is to enable debug logging and trigger the hook again.